"No account needed" and "Continue with Claude" are the labels for signing up for an app while connecting it to Claude, part of a beta feature that only some apps offer. The option works on the web and in Claude Desktop. It's absent in Claude Mobile, in an Enterprise organization, and for apps that ask for a setup detail first, such as a region. It's also missing if the app is already in the connectors list, even when connecting was never finished; removing the app and connecting again addresses that case. The app's login page may still have a usable "Sign in with Claude" button.